Queued events can turn up in the history that a client fetches when reconnecting to a Claude Managed Agents session. Marking one as seen would make ID-based deduplication drop the processed copy that the live stream delivers later. These events are recognizable by their missing `processed_at` value. In the TypeScript SDK, put `if (!event.processed_at) continue` at the top of the loop over `client.beta.sessions.events.list(session.id)`, so they are neither handled nor recorded.